On Claude Platform, the job of cache diagnostics is explaining prompt cache misses: it lets a developer find out why a given request missed the prompt cache. It is a companion to prompt caching, the Claude API feature that is set with `cache_control`. The page `https://platform.claude.com/docs/en/build-with-claude/cache-diagnostics.md` describes how to use it and is the place to check for any beta header that it needs.